While reviewing a pull request for a recipe app, Mei notices that the new requests don't say which geography should handle inference. She wonders what the Anthropic workspace does when that parameter is left out.

Each workspace has a default for this case, and Terraform can read it. The `anthropic_beta_workspace` data source in the Anthropic Terraform provider (`anthropics/anthropic`) exposes `data_residency.default_inference_geo`, a read-only String. It is the inference geo applied when requests omit the parameter. Its available values are "global" and "us", so the output below shows one of those two. It is a separate attribute from `allowed_inference_geos`, which lists the permitted geo values.

```hcl
data "anthropic_beta_workspace" "recipes" {
  workspace_id = var.workspace_id
}

output "default_geo" {
  value = data.anthropic_beta_workspace.recipes.data_residency.default_inference_geo
}
```